Handoffs between phases of the traditional software development lifecycle (SDLC) are manual and clunky, by Anthropic's account. Its answer keeps the old control objectives but enforces them in new ways, turning the linear flow into a loop with AI at every point and automated handover from one stage to the next. Most organizations, Anthropic says, fall between the fully traditional and fully transformed ends. The approach goes by several names, including agentic SDLC, AI SDLC and agentic software development; Anthropic's August 2026 playbook calls it the AI-native SDLC.